**Our production system isn't Fusion, Infor, Microsoft 365 or NetSuite, so I assume Claude for Manufacturing is useless for that data?**

That assumption is mistaken. Claude for Manufacturing has connectors for only those four systems, but Anthropic says manufacturers can also use the plugin with systems that have no connector. The method is to save regular exports from the unconnected system to Microsoft 365. Claude then works from those files to draft a quote or compile a production report. In that arrangement Claude reads the exported files, which it reaches through the plugin's Microsoft 365 connector.